**Questions between an operator and a client developer about files on self-hosted Claude Managed Agents**

An operator runs a self-hosted Claude Managed Agents server with sandboxes on Kubernetes. A developer wants agents to work on files through the Files API, which is in preview there.

*Developer: The Files API is on. Why can't my agent see attached files in its sandbox yet?*
On Kubernetes, copying files in and out of sandboxes takes one more container in each sandbox pod. It is built from `kubernetes/filesync/Dockerfile` in the archive of the release we run, and pushed as `$REGISTRY/cma-filesync:$TAG` using the same build variables as our other images.

*Developer: How much does that container use up?*
Each pod's limits grow by 0.5 CPU and 128 MiB of memory.

*Developer: Does one command enable it everywhere?*
No. After `sandbox.files.enabled` is set to `true` in an environment's sandbox values file, that environment's sandbox chart gets its own upgrade. For a release named `cma` in the namespace `cma`, the command is:

```bash
helm upgrade cma kubernetes/chart --namespace cma -f cma-values.yaml --wait
```

Another environment uses its own release name, namespace, values files, and `--set` options.

*Operator: What changes in your client once that's done?*
I start new sessions, because those with an existing sandbox don't gain copying. My file requests also carry the `self-hosted-files-2026-12-09` beta. With cURL it goes in the `anthropic-beta` header, and with the `ant` CLI it follows `--beta`. On `ant` session commands I add `--beta managed-agents-2026-04-01` too.